Being asked to pick a language after tapping the microphone icon in Claude for iOS or Claude for Android means the user is trying dictation, the app's speech-to-text input, for the first time. The preferred language has to be chosen at that point. Anyone who picks the wrong one, or wants a different one afterward, can change it in Settings.